An operations manager trying out quoting tools asks which CAD actions in a plugin have actually been exercised and which have not.

For the rfq-to-quote skill in the Claude for Manufacturing plugin, the design-step reference names two untested areas and requires Claude to disclose them. The first is on Path B, which adapts a prior part's model in Fusion: its open, save-as-new and untouched-check calls have not been run through the connector. Claude says so at Gate 3, the pause where an estimator confirms or corrects the geometry, whenever Path B ran.

The second is on Path C1, which handles a STEP file with no drawing. STEP import through the connector is unverified, because it has never been run in the repo. Claude says so on the line, every time.